# Checklist: three Compliance API settings where true has exceptions

The Compliance API returns an organization's enforced settings from `GET /v1/compliance/organizations/{organization_id}/settings`. For the booleans below, a true value comes with conditions that the flag alone does not reveal. Go through them before reporting a feature as fully in effect.

**Scanning of uploads: `claude_ai_skill_plugins_scanning_enabled`**
- True means that skills and plugins are scanned for security concerns at upload.
- Exception: when a member's custom role does not include scanning, that member's own uploads are not scanned. The endpoint does not reflect role limits, so review custom roles separately.

**Live sharing of Data artifacts: `claude_data_live_sharing_enabled`**
- True means that an editor can allow viewers in the organization to run the artifact's queries through the editor's connector access, which shows them results without their own access to the data source. The admin label is "Live sharing", under "Data".
- Exception: Access Transparency or organization-wide zero data retention might block the feature anyway.

**Organization at desktop sign-in: `claude_desktop_organization_required`**
- True means that a member who belongs to another organization too must switch to this one on signing in to Claude Desktop. The admin label is "Require this organization in Claude Desktop".
- First exception: device management, or the settings of another organization, can prevent the switch.
- Second exception: the setting does nothing to stop a person from signing in with another account.